`default_config` and `configs` are the two optional fields on an `mcp_toolset` entry, the `tools` item that references a remote server in the Claude API's MCP connector (beta). `default_config` holds the defaults for all of that server's tools; `{"enabled": false}` gives allowlist mode. `configs` holds overrides for individual tools, keyed by tool name.

```json
{"type": "mcp_toolset", "mcp_server_name": "example-mcp", "default_config": {"enabled": false}}
```